`modal.Volume` provides session persistence on the Modal tier of the Claude Cookbook recipe "Hosting your agent", which hosts a Python Claude Agent SDK agent. The volume is mounted at `/data` and relies on the same `CLAUDE_CONFIG_DIR` trick as the Docker tier. A workload with many sandboxes writing concurrently may hit Volume commit-semantics issues. In that case the recipe recommends swapping in a SessionStore, an adapter that mirrors transcripts to shared storage, which the Kubernetes tier and production deployments also use.

```python
volumes={"/data": sessions_volume},
```